A developer of veterinary scheduling software works on a Windows PC. She is trying to connect Claude to tools on her private network, and the first certificate command fails because PowerShell cannot find `openssl`.

She has missed one of the three prerequisites of the MCP tunnels quickstart on Claude Platform, the research preview feature that lets Claude call a private MCP (tool) server. The local setup requires:

* Docker and Docker Compose on a machine with outbound internet access.
* A role in the Claude Console that can manage MCP tunnels.
* OpenSSL 1.1.1 or later, used to generate the CA and the proxy's server certificate.

OpenSSL comes preinstalled on macOS and most Linux distributions. On Windows it has to be installed separately, and the `openssl` binary must be on her `PATH`. Doing both fixes her error.